**Q: We have a short, friendly hostname that redirects to our LLM gateway. I figured I'd give developers that one for Claude Code, since clients follow redirects. Any harm?**

There is, so give developers the exact HTTPS address where the gateway serves. A redirect causes two kinds of trouble for Claude Code. On inference requests, it can drop the request body or strip the credential header. Model discovery, the feature that fills Claude Code's model picker from the gateway's `GET /v1/models` endpoint, treats any redirect as a failure so the credential cannot leak to a redirect target.

To use the friendly hostname, have the gateway serve HTTPS at that address directly instead of redirecting from it.